**Ruled out and preferred: substitutions in anthropic-sdk-rust**

Many rules in the CLAUDE.md of Anthropic's Rust SDK repository, anthropics/anthropic-sdk-rust, set one construct aside in favor of another in hand-written code.

| Set aside | Used in its place |
|---|---|
| a setter on an enum | a setter on the struct of the variant |
| a private flag for a state callers can see | a type or an enum |
| `as_x()` or `is_x()` for a variant of a union | a `match` written by the caller |
| a custom conversion name as first choice | `From`, `TryFrom` or `Into` |
| a positional timeout, limit or switch | a setter on a builder or on the future |

The first two rows follow the principle "What cannot be right does not compile." The last follows "Leave room for the next option", under which positional arguments are kept for what a call can't do without. That rule also bars tuples for values that may gain a part, and it permits a `bool` only as the one argument of a setter named after it.

Other rules name the single place that something comes from. Time comes from `crate::time`, which also works on wasm, and waits come from the client's `AsyncSleep`. Log targets come from `src/lib.md`, and a duration is a number in a field ending in `_ms`.

A separate family of failures is either an enum deriving `thiserror::Error` or an opaque `…Error` with `kind()`, and it converts into `Error` as `Other` unless a variant fits. If an error message includes its cause, `source()` skips the repeated part (`error::source_after`), while `Error::downcast_ref` still finds it.